# How to fill in a variant manifest by hand (claude-for-manufacturing)

The variant manifest in Anthropic's claude-for-manufacturing plugin describes the design variants in a trade study. It is normally produced by the `design-space-explore` skill, but its contract requires that a mechanical engineer with no CAD backend can write one in a spreadsheet. The consuming skill, `trade-study-report`, is document-only and must not demand anything that only a CAD tool could supply, so every CAD-specific field can be left out.

**Step 1: complete the required header.** Enter `contract_version` as an integer, `site` for the plant (needed even on a hand-authored manifest), `study_ref` to link the variants to their trade study, and `variant_count_confirmed` as a boolean saying whether the engineer approved the count before generation.

**Step 2: list what varies.** `parameters_varied` is also required. Each object in the list gives a name, a unit, a range, and a step or sampling strategy:

```yaml
parameters_varied:
  - { name: wall_thickness, unit: mm, range: [3.0, 5.0], step: 0.5 }
  - { name: rib_count, unit: count, range: [2, 4], step: 1 }
```

**Step 3: add one row per variant.** Each row needs a `variant_id` that is stable and traceable to its parameter set, `parameter_values` with one entry for every parameter listed in step 2, a `status`, and a `source_ref` stating where the row's values came from. Omit `document_ref`, which is absent on a hand-authored row. `analysis_results` is optional.

**Step 4: set the status.** The allowed values are `generated`, `regeneration_failed`, `skipped`, `hand_authored` and `reused_existing`. Any status other than `generated` makes `status_detail` required; that field is where a row explains why a variant failed or was skipped.